**Q: All I have is a summary of the hearing. Am I right that brief-section-drafter shouldn't put the judge's remarks in quotation marks?**

You are right. The brief-section-drafter skill, in the litigation-legal plugin of Anthropic's claude-for-legal repository, has a verbatim-quote rule. It tells Claude never to put quotation marks around words attributed to opposing counsel, a witness, the court or any record document unless the exact passage is open and can be cited. Working from memory or from a summary means no quotation marks.

The skill reasons that an almost-right quote is worse than a paraphrase for three reasons: it misrepresents the record, it is sanctionable if filed, and it will be caught.